If the option to turn on HIPAA-ready API access is missing for you in the Claude Console, ask an organization admin, since admins are the ones who review and execute Anthropic's standard business associate agreement (BAA). The exception is an organization that needs a negotiated BAA, which goes through the Anthropic sales team. For eligible organizations accepting the standard BAA, the whole step happens on the Console's Data privacy page, found at `platform.claude.com/data-controls/privacy`.